A pharmacy supervisor, Ravi, is frustrated with an assistant whose handover notes keep missing information. His first draft of her review calls her careless, and he senses that the wording is wrong without knowing what to put in its place.

One tip in the `performance-review` skill from Anthropic's human-resources plugin applies directly: "Focus on behaviors, not personality." The skill illustrates it with a pair of sentences, setting "Your documentation has been incomplete" against "You're careless." The first describes something the employee did, which is the kind of feedback the skill advises. The second labels the person's character.

Ravi can drop the word "careless" and write that her handover notes have been incomplete. In the manager review template, which he gets by running `/performance-review manager` with her name, that point goes under Areas for Development, where the template also asks for specific, actionable guidance.